A QA analyst gets a fresh build of a real-estate app with live video tours and has a few minutes to judge whether the Zoom video part is basically healthy. He wants the smallest useful set of tests.

The Video SDK React Native 5-Minute Preflight Runbook, part of the Zoom plugin in the anthropics/knowledge-work-plugins repository, lists three quick probes to run before deep debugging:

- Token issuance and the join flow succeed once end-to-end.
- Audio and video publish-subscribe operations complete with the expected callbacks.
- Leave and rejoin work without leaked listener or stream state.

In practice he gets a session token from the backend and joins, then publishes and subscribes to audio and video while watching the callbacks, then leaves and rejoins to see whether anything from the first visit lingers.